`pr-test-analyzer` is the test coverage agent in the PR Review Toolkit, a pull request review plugin in Anthropic's `claude-plugins-official` repository. When it finds a gap in a pull request's tests, it gives that gap a rating on a scale of 1 to 10. The plugin's README defines the top of the scale as "10 = critical, must add", so a gap rated 10 is critical and the missing test must be added.